**Test plan for a parser of Claude cost breakdown rows**

The component under test consumes this Python SDK call to Claude Platform's Usage and Cost Analytics API, which is in beta:

```python
import anthropic
from decimal import Decimal

client = anthropic.Anthropic()

rows = client.beta.organization.analytics.cost.list(
    starting_at="2026-09-01T00:00:00Z",
    ending_at="2026-10-01T00:00:00Z",
    group_by=["model", "cost_type", "token_type"],
)

for row in rows:
    key = (row.group.model, row.group.cost_type, row.group.token_type)
    print(key, Decimal(row.cost.amount) / 100)
```

**Case 1: row shape per model.** Build a fixture for `claude-opus-5` with five rows whose `cost_type` is `tokens`, one per token type (`cache_read_input_tokens` is one), plus a single row each for `web_search`, `code_execution`, and `session_usage`. Expect eight distinct keys.

**Case 2: unit conversion.** Feed an `amount` of `"41280.000000"` and expect 412.80 dollars. Amounts are decimal strings in cents with six decimal places, so a parser that skips the division overstates cost a hundredfold.

**Case 3: choice of field.** Give `list_amount` the value `"51600.000000"` and confirm that the report still shows 412.80. `amount` reflects discounts and precedes credits, while `list_amount` is the list-price figure. `currency` is `"USD"` in every fixture, since no other value occurs.

**Case 4: null request counts.** Set `requests` to `null` on all rows, which is what `GET /v1/organizations/analytics/cost` returns whenever `cost_type` or `token_type` is grouped. The parser must neither crash nor record the value as zero requests.

**Case 5: oversized pages.** Supply a page with more rows than the `limit` that was requested. `limit` doesn't apply to `cost_type` or `token_type`, so such a page is valid and no row may be dropped.